**`/config` and notifications in Claude Code**

`/config` is the Claude Code command through which Claude Code's own notification channel can be set. The option is found under notifications. It sits apart from the bell setting in the terminal application, which is the thing to check when the terminal's alert sound isn't heard in screen reader mode (Claude Code version 2.1.181 or later).

```
/config
```